An engineering manager named Olu has watched individual developers adopt AI tools in their own ways. He has started a rough document of team habits and wants course material about AI in the software development process to read alongside it.

Claude Academy lists a course titled "The AI-native SDLC playbook" (SDLC is short for software development life cycle). It belongs to the "Learn the products" group at academy.claude.com/courses, contains 14 lessons, and has a listed duration of 1.5 hr. Olu should know one thing before assigning it to his team: the course is listed with no quiz and no completion badge. If he planned to track participation by collecting badges, he needs another way to record who finished this one.